The `includeContext` field in the Model Context Protocol (MCP) had two values, `"thisServer"` and `"allServers"`, that were soft-deprecated from protocol version `2025-11-25` onward. Specification revision 2026-07-28 reclassified both as Deprecated under SEP-2596. Implementations should either leave the field out or set it to `"none"`. The two values will be removed no later than the Sampling feature itself, which that revision also deprecated.

```json
{ "includeContext": "none" }
```